A museum's collections database has a small service on port 9000 that answers tool calls at `/mcp` and also hosts a staff dashboard at `/dashboard`. The developer wants Claude to use the tools and assumes that only `/mcp` will become reachable.

That assumption is wrong for an MCP (Model Context Protocol) tunnel in Claude Enterprise. A server is added with a route, a single line that maps a name to an internal URL without a path:

```yaml
collections: http://collections-mcp.example.corp:9000
```

A route exposes each path on its internal host and port to Claude and to any process that can reach the tunnel's proxy. With the line above, `/dashboard` is exposed along with `/mcp`. Before adding the route, the developer reviews everything served on that host and port, and decides to move the dashboard elsewhere.